**Can Claude actually check whether a paper's numbers hold up, or does it just summarize?**

It can check them. In Claude.ai, Claude can parse a published manuscript, extract every statistical claim it makes, and rerun each analysis on the raw data files you provide. Because Claude reads the paper while also running statistical analyses on the data, you get a comparison between what the authors reported and what their data produce. That helps you understand whether the study's conclusions are supported by its data. The condition is that you upload the data files along with the paper, since the recalculation is done on those files. Working through a verification this way also teaches you what to watch for when assessing research methods.